**Rate limits for Claude Fable 5.2**

The rate limit for Claude Fable 5.2 on Claude Platform is separate from the rate limit for Claude Opus 5. Its token limits are also lower at each tier. An organization that plans to change its model ID from `claude-opus-5` to `claude-fable-5-2` should look at its rate limits before production traffic moves, since the numbers it knows from Claude Opus 5 don't describe the new model.